**My validation library implements Standard Schema, but our pinned version can't emit JSON Schema. Does that rule out structured outputs in Anthropic's TypeScript SDK?**

No. The beta helper `betaStandardSchemaOutputFormat(schema, options?)` does two separate jobs. For the request, it derives the JSON schema sent to the API from the schema's `~standard.jsonSchema` interface, known as Standard JSON Schema. For the response, it validates and parses with the schema's synchronous `~standard.validate`.

When your library or version lacks `~standard.jsonSchema`, supply the first part yourself through the `jsonSchema?: Record<string, unknown>` option:

```ts
format: betaStandardSchemaOutputFormat(schema, { jsonSchema: myJsonSchema })
```

The API then receives `myJsonSchema` in place of a derived one, and your library still validates the reply. Call it through `client.beta.messages.parse()`, since Standard Schema support lives in the beta namespace.